# Troubleshooting: missing tool calls with strict tool use

Strict tool use on the Claude API is enabled by putting `strict: true` on a tool definition, which makes Claude's tool inputs follow the tool's JSON Schema. A strict call can still go wrong in two ways: its input might not match the schema, or it might name a client tool that the request never included. The symptoms below can follow.

**The response has fewer tool calls than you expected, and no error was raised.**
On models later than Claude 5.5, a mismatched call can leave the response short of tool calls without any error. An agent loop should work from the `tool_use` blocks that are present and should not assume a fixed count.

**The stop reason is `schema_enforcement_failed`.**
This outcome is rare. Throw the entire response away and execute none of its tool calls, including the ones that look well formed.

**Output tokens went further than the visible content explains, or thinking blocks stopped appearing.**
After a call that doesn't match, thinking that never comes back in the response can count toward your output token limit. The remainder of that response might also contain no further thinking blocks.

**Compaction or tool result clearing didn't run.**
A mismatched call can also affect these two features for the rest of the request. Compaction at a token threshold and tool result clearing might not run again until you send the next request.

A reliable check for the good case is the stop reason. When it is `tool_use`, each call's `input` follows its `input_schema` and each `name` is valid, meaning that it comes from the tools you provided or from server tools.